**Default effort where a configured level was expected**

When a Claude Managed Agents session runs at its model's default effort level although the agent specifies another, look at how the session was created. Supplying model settings for that one session swaps out everything in the agent's `model` object, the agent's `effort` included. With no level in the replacement, the default of the replacement's model applies. This holds even if the model ID equals the agent's own. The feature responsible is the per-session `model` override.